**Q: Our long-running agents on Claude Managed Agents need to call MCP servers. Even with WAG we'd still have to store an API key for each server, wouldn't we?**

No. Claude Managed Agents issues Workload Authorization Grants (WAGs) from a credential vault, and that lets long-running agents reach MCP servers without stored API keys. WAG is an open standard built on OAuth in which each agent receives its own short-lived credential from its platform. Issuing is the agent platform's job in the standard, and the aim is for agents to operate across an organization with access that the security team can see and control. As of December 8, 2026, WAG in Claude Managed Agents was a private beta available by request.